Samira's platform team created a new repository on github.com. It's granted to their Slack channel, and she tested in a new thread, yet Claude still reports that the repository returned a 403.

When Claude Tag says a repository isn't available, isn't configured, or returned a 403, the thing to check is the GitHub App installation. The app's repository selection is upstream of the grant in Claude, so granting a repository to a channel doesn't help if the installation doesn't cover it.

Samira opens `claude.ai/admin-settings/source-control` and finds the **GitHub** section. The organization that owns the repository should show **Connected**. A **Needs permissions** status means the install is waiting on a GitHub organization owner, and an organization that isn't listed needs the app installed. This check covers github.com only, not GitHub Enterprise Server repositories.